Grace keeps the software inventory for an engineering department. A colleague asks to add a Claude plugin for the team's Zephyr and QTM4J work, and her form has two blank fields: what the package contains, and where each part runs.

The plugin is SmartBear, listed in the Claude marketplace on claude.com. Its "What’s included" area shows a single item. That item is a connector named Smartbear, written with a lowercase "b", and it is labeled "Runs on your computer".

Grace can therefore fill in both fields directly. The contents are one connector, Smartbear, and the location is the user's own computer, which here means her colleague's machine. For the purpose field, she records that the plugin connects Claude to SmartBear tools, including Zephyr and QTM4J, through the SmartBear MCP server.